**Children of `anthropic.sessions.create`**

`anthropic.sessions.create` spans trace the creation of a Managed Agents session in OpenTelemetry. The Anthropic SDK's version has a single child: the Claude API's span for that request. The API's version has MCP (Model Context Protocol) client spans as children. If the request includes non-empty `initial_events`, the API span also parents the `anthropic.session.turn` span for the session's first turn, along with the span for any retry of that turn.